`attestation` is either an object or `null` on each control in Security posture results from Claude Platform's Compliance API. As an object, it is the attestation that the response shows for the control, and it can appear even while not in effect. It is `null` whenever `status` is `descriptive`, `not_applicable` or `not_evaluated`, and in certain other cases too. For that reason, `null` is no proof that the control was never attested.